Claude Fable 5.2 running at `low` effort outperformed its predecessor at default effort on a coding set, and did so more cheaply. Anthropic counted results over 463 problems of its SWE-bench Pro subset, those whose reference solutions also pass with no network access. Fable 5.2 at `low` solved 94.6% for $0.39 USD per solved task. Claude Fable 5.1 at its default, `high`, solved 92.4% for $1.17 USD, roughly three times as much. These subset scores are not comparable to the public leaderboard.